`role_ids` is a read-only attribute of the `anthropic_beta_rbac_group` resource in the Anthropic Terraform provider. Its type is List of String, and it contains the IDs of the RBAC (role-based access control) Roles attached to the group. A configuration cannot set it, because role attachment is managed in the admin settings and is read-only on the API that the resource uses.